The list of agents looks wrong. A developer at a furniture retailer expects to see the returns-handling agent that a colleague created, but the terminal output doesn't include it, and rerunning the command reveals nothing new.

The next step is to look at the HTTP exchange itself. In the `ant` CLI for the Claude API, commands follow a `resource action` pattern: `beta:agents` is the resource (agents are in beta, so they sit under the `beta:` prefix) and `list` is the action. `--debug` is a global flag, and this command places it right after `ant`, ahead of both:

```bash
ant --debug beta:agents list
```

The CLI then prints the exact request and response, with headers and body, to stderr, and it redacts API keys. The developer can check the host and headers that went out and read what the API returned.